**Q: Whenever I'm unsure about a charge I park it in "Ask My Accountant" in QuickBooks. That counts as categorized, so month-end-prep should leave those alone, shouldn't it?**

It won't leave them alone. The month-end-prep skill in Anthropic's small-business plugin (anthropics/knowledge-work-plugins) tells Claude to flag those transactions as uncategorized, and describes "Ask My Accountant" as QuickBooks' built-in "I don't know" category.

The test looks at `AccountRef.name`, the field that holds a transaction's GL (general ledger) account category. A transaction is flagged as uncategorized when that field is any of the following:

- "Uncategorized Income"
- "Uncategorized Expense"
- "Uncategorized Asset"
- blank or null
- "Ask My Accountant"